**Q: My skill came back with a "fail" after I uploaded it to Claude. What does that mean, and how do I find out why?**

A fail is the most serious of the three results from skill and plugin scanning, the Enterprise feature that checks skills and plugins when they're uploaded or edited. It means the scan detected malicious content. The skill is blocked and can't be used unless someone with the right permission in your organization allows it. To learn the cause, read the banner shown on the skill, which explains the specific reason it was flagged. The same applies to a plugin that fails.